**A reviewer flags `true` turning into `false`**

A pull request updates how a food-truck locator gives Claude two tools from a remote server. The reviewer sees an on flag replaced by an off flag and marks it as a typo.

The change is correct. The app uses the MCP connector, a beta Messages API feature for remote Model Context Protocol (MCP) servers. Under the deprecated `mcp-client-2025-04-04` header, the server definition contained:

```json
{"tool_configuration": {"enabled": true, "allowed_tools": ["tool1", "tool2"]}}
```

Under `mcp-client-2025-11-20`, the same allowlist is an MCPToolset in `tools`:

```json
{
  "type": "mcp_toolset",
  "mcp_server_name": "example-mcp",
  "default_config": {"enabled": false},
  "configs": {
    "tool1": {"enabled": true},
    "tool2": {"enabled": true}
  }
}
```

The new pattern turns the server's tools off by default and then enables the chosen ones by name. For that reason `default_config.enabled` is `false` whenever `allowed_tools` is being translated, even though the old `tool_configuration.enabled` was `true`.